Organizations that want to configure Claude Enterprise for healthcare have two related options from Anthropic. One is contractual: they can request a Business Associate Agreement (BAA) and execute it with Anthropic. The other is the plan itself, which brings HIPAA compliance capabilities along with BAA availability. Anthropic calls these plans HIPAA-ready Enterprise plans.